No error appears in the logs of a library's overdue-book assistant, which puzzles its developer. He set the sandbox to a newer dated version so that Claude's scripts could call the catalog-lookup tool directly, and on Claude Haiku 4.5 that never happens.

This is how the code execution tool works on that model. Claude Haiku 4.5 (`claude-haiku-4-5-20251001`) accepts the `code_execution_20260120` and `code_execution_20260521` tool types, so the request goes through. Programmatic tool calling, meaning sandboxed code that calls the request's other tools, isn't available on it. REPL state persistence depends on programmatic tool calling and is missing as well. Both newer versions therefore act like `code_execution_20250825`, with Bash commands and file operations.

The developer can keep Claude Haiku 4.5 for plain shell and file work. To confirm that a replacement model's sandboxed code can call other tools, he can read the Models API's top-level `capabilities.code_execution` value.